A product manager at an online retailer asks why proving that the site can survive a holiday rush will take her engineers several sprints instead of a few days.

The explanation appears in Anthropic's article "Optimize code performance quickly" (October 6, 2025), under load testing and benchmarking. Developers create traffic simulations to establish a performance baseline, implement improvements, and then measure how throughput (work handled over time) and latency (delay per request) change under simulated production load. According to the article, accurate load testing needs sophisticated environment setup and realistic data generation. Each round also means implementing changes, deploying them to test environments and collecting metrics, and the article says this cycle extends optimization projects across multiple sprint cycles. Her engineers' estimate covers that setup and those repeated rounds.